**My Claude Code plugin is useless without two others. How do I declare that?**

The `deploy` plugin in my marketplace needs `git-helpers` and also `linter` from a marketplace called `shared-tools`. What's the syntax?

**Answer:** Add a `dependencies` array to the `deploy` entry in `marketplace.json`. It lists the plugins that must be enabled for this one to work. Each item takes one of three forms: `"name"`, `"name@marketplace"`, or an object.

```json
"dependencies": ["git-helpers", "linter@shared-tools"]
```

The first item uses a plain plugin name, and the second adds the marketplace name after `@`. Because `linter` lives elsewhere, also look at the top-level `allowCrossMarketplaceDependenciesOn` array, which names the marketplaces whose plugins may be installed as dependencies.